**`allowed_domains` across several agents is an intersection**

`allowed_domains` lists the only hosts that `web_search` or `web_fetch` can reach. When more than one such list applies to a thread in a Claude Managed Agents (beta) multiagent session, a host is reachable only if every list covers it. Say the session's agent allows `example.com` and `example.org`, and an agent listed in `predefined_agents` of `subagents` allows `example.org` and `example.net`. The listed agent's tool can then reach `example.org` and its subdomains, and neither of the other two domains.